Should every script go? Ingrid runs a platform team whose Claude Code plugin has a file-size limit, a call to a security scanner and a tangle of pattern-matching for dangerous commands. She needs to decide which to rewrite as plain-language rules.

The plugin-dev hook migration guide in anthropics/claude-plugins-official draws the line in its conclusion. It says that migrating to prompt-based hooks, where an LLM evaluates natural language criteria, makes plugins more maintainable, flexible and powerful. It also says that command hooks, which run scripts, should be reserved for deterministic checks and external tool integration.

Applied to Ingrid's plugin, the size limit is deterministic and stays a command hook, like the guide's example that denies files over 10000000 bytes. The scanner call integrates an external tool with a yes/no answer, so it stays too. The dangerous-command matching becomes a prompt hook.